Two routes are open to teams that use Model Context Protocol (MCP) servers with Claude. A team that wants an MCP client of its own can build one by following the Model Context Protocol guide at https://modelcontextprotocol.io/docs/develop/build-client. A team whose goal is to connect Claude to MCP servers through Claude Platform can turn to the feature made for that purpose, the MCP connector.